**Q: I thought WSL was the only way to run Claude Code on a Windows machine. Search is slow there and skips matches. Am I stuck with it?**

No, Claude Code can also run natively on Windows. If search is slow or incomplete under WSL, consider switching to native Windows for better file system performance. The trouble on WSL may come from disk read penalties when working across file systems, which can produce fewer matches than expected.

Staying on WSL is still workable. You can put the project on the Linux filesystem (`/home/`) rather than the Windows filesystem (`/mnt/c/`) if possible, or narrow your searches to particular directories or file types.